A weather comparison widget gets one reply from Claude that asks for conditions in three cities. The developer's Go code answers by adding three separate messages to the conversation, one per city.

A manual tool loop with the Anthropic Go SDK, in which the application executes tool calls itself, sends them together. All tool results from one response are collected in a `[]anthropic.ContentBlockParamUnion` and go back in a single user message. `anthropic.NewUserMessage` is variadic, so the slice spreads straight into it:

```go
toolResults := []anthropic.ContentBlockParamUnion{}
for _, block := range resp.Content {
    if _, ok := block.AsAny().(anthropic.ToolUseBlock); ok {
        result := "sunny" // run the real lookup here
        toolResults = append(toolResults,
            anthropic.NewToolResultBlock(block.ID, result, false))
    }
}
if len(toolResults) == 0 {
    break
}
messages = append(messages, anthropic.NewUserMessage(toolResults...))
```

Each `tool_result` block carries the ID of its own tool call, so the three cities' answers stay distinct inside one turn.